The tunnel edge is one of two endpoints that a Kubernetes cluster contacts when it runs Anthropic's MCP tunnel Helm chart (Claude Platform, research preview). It needs outbound access on port 7844, over TCP and over UDP alike. The second endpoint is `api.anthropic.com`, which needs outbound TCP on port 443. Both are prerequisites, so arrange them before installing the chart.